# Briefing: customer-managed encryption keys on `anthropic_workspace`

**What the argument does.** A customer-managed encryption key (CMEK) is attached to a Workspace through `external_key_id`, an optional argument of the `anthropic_workspace` resource in the Anthropic Terraform provider (public beta). The value is the ID of a CMEK configuration, and such configurations are created with the External Keys API. Once it is set, data stored for the Workspace is encrypted with the referenced key. CMEK must be enabled for the organization before the argument can be set.

**Permanence.** The field is write-once. An attached key cannot be detached or replaced, and a plan that changes the value fails. Rotation happens outside Terraform's view of this argument: the underlying key is rotated on the cloud KMS (key management service), and `external_key_id` stays the same.

**Moving to another key.** The route to a different value is a new workspace, declared as another `anthropic_workspace` resource, followed by a move over to it. One case slips past the plan check. A value not known until apply, such as the `id` of a resource that the same plan creates, passes the plan. If it then turns out to be different, the apply fails and the workspace stays as it is.

**User profiles.** A workspace and its key must have the same user profile, or both must have none. The workspace's profile is set with `user_profile_id`.

**Scoping by cloud.** The read-only `compartment_id` attribute identifies the Workspace's encryption compartment. For an AWS KMS key that isn't bound to a user profile, the key-policy condition references this value so that the key is scoped to the compartment. On GCP and Azure, Anthropic enforces the compartment binding automatically, and the key configuration does not need to mention the value.